Data loss becomes unavoidable in some rollbacks of self-hosted Claude Managed Agents to release 0.18.0 or older. Those releases won't accept a database with a certain history, so a redeploy is ruled out, and restoring the backup costs you every write made after the backup began. Ask two questions about that history. Has any agent ever begun a dynamic workflow run, including one that failed? Was `skills.store` ever set on every server simultaneously, even if it has since been taken out? A yes to either question means that the old release refuses the database.